A developer who gives Claude persistent memory on the Claude API chooses the storage location and storage method personally, because the memory resides wholly in their application and infrastructure. Claude never runs the file operations itself: it asks for them, and application code executes them. A tool that works this way is called client-side, and that is how the memory tool operates on Claude 4 and later models.